# Worked example: which calls leave the Claude Code sandbox?

A developer enables Claude Code's Bash sandbox and uses `sandbox.excludedCommands` to name commands that should run outside it:

```json
{
  "sandbox": {
    "enabled": true,
    "excludedCommands": ["docker *", "git *"]
  }
}
```

A call is taken out only if the entries cover all of its commands, and certain call shapes can stay sandboxed even so. Here is how that plays out.

1. `npm ci && docker build .` stays sandboxed, because neither entry covers `npm ci`.
2. `cd build && docker compose up` stays sandboxed. A `cd`, `pushd`, or `popd` anywhere in the call can have this effect, and listing `cd` as an entry changes nothing.
3. `/usr/local/bin/docker ps` and `make up` can stay sandboxed, the first for its full path and the second as a `make` target. The same goes for commands that start with `sudo`, `eval`, `xargs`, or `unshare`, and for a command name read from a variable.
4. `docker build . > build.log` can stay sandboxed because of the redirection, as can a call with a `<<EOF` heredoc. A redirection that merely duplicates a file descriptor, such as `2>&1`, is exempt from this rule.
5. A Docker command inside an `if` or `for` block, a subshell, or a call with command substitution can stay sandboxed.
6. `git clone <url> vendor/lib` runs outside the sandbox.
7. `git clone <url> ~/tools` stays sandboxed. A clone drops a whole file tree, possibly with executables, wherever its destination points. The rule covers `git clone`, `git init`, `git worktree add`, `git worktree move`, and `git bundle create` whenever a path argument is absolute, starts with `~`, or has a `..` segment.

These shapes aren't the complete list, and other shapes can also keep a call sandboxed.